**Memory tool commands `view`, `create` and `str_replace` in use**

`view`, `create` and `str_replace` are the Claude API memory tool commands that the research agent called in the Claude Cookbook's all-three-primitives run (March 20, 2026). The memory tool gives an agent persistent files under `/memories`. The agent applied `view` to the directory and to one file, `create` to three new files, and `str_replace` to update the summary. The calls, by turn:

```
turn 1   view /memories
turn 3   create /memories/batch1_notes.md
turn 6   view /memories/batch1_notes.md
turn 7   create /memories/batch2_notes.md
turn 8   create /memories/comparative_summary.md
turn 12  str_replace /memories/comparative_summary.md
```